**Only this project, and the finished work too**

Tomás freelances for four clients and keeps each one's code in its own folder. His end-of-day script lists his Claude Code sessions with `claude agents --json`, but the output mixes all four clients together and leaves out the jobs that already finished, which are the ones he wants to write up.

Two flags fix both problems. `--all` adds completed background sessions, meaning sessions that run without a terminal attached, to the JSON array. `--cwd <path>` limits the list to sessions started under that directory.

```bash
claude agents --json --all --cwd ~/clients/bakery-site
```

The flags are independent. Tomás can drop `--cwd` for a report across every folder, or drop `--all` to leave completed background sessions out. The command belongs to agent view, which is in research preview.